Ctrl+X starts default Claude Code chords in several places beyond the chat input. Followed by Ctrl+B, it forms `ctrl+x ctrl+b`, which belongs to the `Task` context. Followed by plain B, it forms `ctrl+x b` in `DiffPanel`, from v2.1.260. The arrow chords `ctrl+x left`, `ctrl+x right`, `ctrl+x up` and `ctrl+x down` live in `Pane`, while `ctrl+x x` is bound in both `Pane` and `PaneField`. The remaining four are in `PermissionPrompt`: `ctrl+x r` from v2.1.335, `ctrl+x ctrl+r` from v2.1.337, and both `ctrl+x y` and `ctrl+x o` from v2.1.345.